`server_card_check_failed` is the code for exit `15` in the MCP Inspector CLI, returned when any check in `server-card/check` fails. One such failure is `Expose-Headers` missing `ETag`, which stops browser clients from revalidating the Server Card. Warnings, such as a wrong media type, plain HTTP or a different `Cache-Control`, don't fail the run. The report goes to stdout only, so `--output` is refused and stdout has to be redirected:

```bash
mcp-inspector --cli --method server-card/check example.com --format json > report.json
```